# Zoom WebSocket events: structure and common types

An application subscribed to Zoom events over a WebSocket receives JSON messages in the same format that Zoom uses for webhook events. The `setup-zoom-websockets` skill, part of the partner-built Zoom plugin for Claude in Anthropic's knowledge-work-plugins repository, illustrates the format with a `meeting.started` event:

```json
{
  "event": "meeting.started",
  "event_ts": 1706123456789,
  "payload": {
    "account_id": "abcD3ojkdbjfg",
    "object": {
      "id": 1234567890,
      "uuid": "abcdefgh-1234-5678-abcd-1234567890ab",
      "host_id": "xyz789",
      "topic": "Team Standup",
      "type": 2,
      "start_time": "2024-01-25T10:00:00Z",
      "timezone": "America/Los_Angeles"
    }
  }
}
```

Three keys sit at the top level. The `event` key names what happened, `event_ts` is a timestamp, and `payload` holds the `account_id` together with an `object`. In this sample the `object` has seven fields: `id`, `uuid`, `host_id`, `topic`, `type`, `start_time` and `timezone`.

The skill lists ten common events. Seven concern meetings: `meeting.created` (meeting scheduled), `meeting.updated` (meeting settings changed), `meeting.deleted`, `meeting.started`, `meeting.ended`, `meeting.participant_joined` and `meeting.participant_left`. For the joined event, the skill's code takes the person's name from `event.payload.object.participant.user_name`. The remaining three are `recording.completed`, sent when a cloud recording is ready, `user.created`, sent when a new user is added, and `user.updated`, sent when user details change.

Events are chosen when the subscription is configured. In the Server-to-Server OAuth app, the developer opens Feature → Event Subscriptions, adds an Event Subscription, sets the method type to WebSockets and selects the events wanted. Saving the subscription generates an endpoint URL.